Headcount reconciliation recurs with each monthly close, and every round relies on the same cost-center map and the same rules for telling an FTE (full-time equivalent) from a contractor. To have both stay attached every month in Claude Cowork, take the folder that holds your headcount files and create a project from it.